**Q: If I point the Claude Security plugin at one pull request, it just reads the diff, right?**

It reads more than that. Scan Changes, the option in the beta Claude Security plugin for Claude Code that handles pull requests, points the same analysis used by the whole-repository Scan Codebase option at a narrower target. That target can be a pull request, a single commit, or the changes on a branch. The research agents still read the whole repository for context rather than the diff alone. The changes set the focus of the scan, while the rest of the codebase remains part of what the agents read.